"Summary of Changes from Previous Version" is a table on the title page of `FDA-Clinical-Protocol-Template.md`, the protocol template in the clinical-trial-protocol skill of Anthropic's anthropics/healthcare repository. It follows the version number and the date. The table has three columns, and the template leaves its rows blank for the writer to complete:

```
| Affected Section(s) | Summary of Revisions Made | Rationale |
|---|---|---|
| | | |
| | | |
```